OnlyFonts is a plugin in the Claude marketplace, where its listing sits at claude.com/marketplace/plugins/onlyfonts. What it offers is described in one line: "Free, openly licensed fonts and the CSS to use them." The plugin therefore supplies two things, the fonts themselves and the CSS needed to put those fonts to use. Its maker is given as "system operator", and the listing carries the Anthropic verified mark.